The header `anthropic-beta: ce-project-tags-2026-10-09` must appear on every request to Add Project Tag Value, the Claude Admin API endpoint that adds a value to a project tag key's list. It is required because the Admin API for project tags is in beta for eligible Claude Enterprise organizations. The SDKs and the `ant` CLI send the header automatically. Omitting it produces a `404`, and so does calling from an organization that doesn't have access to project tags.